An administrator who wants Claude Code users on Fable 5.1 alone should list `claude-fable-5-1`, because the shorter `claude-fable-5` lets in Fable 5 and Fable 5.2 as well. The difference comes from prefix matching: a later model ID that adds another segment to a listed version prefix counts as a match. Prefixes like these, or like `claude-sonnet-4-5`, are one of three entry types that the `availableModels` allowlist accepts. The other two are a whole family, written as `sonnet` for example, and a full ID such as `claude-sonnet-4-5-20250929`.